A refusal by the person and a sign-in that keeps breaking are reported to Claude with different codes, though both travel to the `redirect_uri` in Claude's authorization request with Claude's `state`. In beta sign-up with Claude from a connector, declining on your permission screen, or canceling on your login page after `auth.claude.com` answered `access_denied`, maps to `error=access_denied`. Any other failure of your sign-in request that persists after the person tries again maps to `error=server_error`.